When a code change touches more files than three reviewer subagents can cover, a Claude Managed Agents (beta) coordinator can move to a workflow run that gives each file to a Concurrency reviewer. You state that threshold in plain language in the coordinator's `system` prompt. The Python arguments below, for `client.beta.agents.create`, pair the instruction with a config that lists the existing `reviewer` agent for both kinds of delegation.

```python
system="Send the changed paths and invariants to three Concurrency reviewers. When the change touches more files than three reviewers can cover, start a workflow run that gives each file to a Concurrency reviewer instead.",
multiagent={"type": "multiagent_20261001",
            "subagents": {"type": "enabled", "predefined_agents": [reviewer.id],
                          "inline_agents": {"type": "disabled"}},
            "workflows": {"type": "enabled", "predefined_agents": [reviewer.id],
                          "inline_agents": {"type": "disabled"}}},
```